**Do Agent Skills force us onto beta types?**

*Our Java service is written entirely against `client.messages()`. I remember Skills as a beta-only thing and would rather not port everything.*

No port is needed. Agent Skills are non-beta in the Anthropic Java SDK, so the request stays on `client.messages()`. Three types build it: `ContainerParams`, `SkillParams` and `CodeExecutionTool20260521`. Check the date on that last class, because the SDK also has `CodeExecutionTool20260120`, which is the one used for programmatic tool calling.

Once Claude's run has produced output, retrieve it by file id:

```java
client.files().download(fileId)
```

That download call is made on `client.files()`, a separate service from the one that sends messages.